Claude Opus 4.6 and Claude Sonnet 4.6 had their 1M token context window taken out of beta on March 13, 2026, at standard pricing. From then on, Claude API requests over 200k tokens worked automatically on these two models and needed no beta header. The change did not cover every model with the larger window: on that date it remained in beta for Claude Sonnet 4.5 and Claude Sonnet 4.